AWS Web Search is a plugin for Claude, listed in the Claude marketplace at claude.com/marketplace/plugins/aws-web-search. It supplies Claude with web results that are current and cited. Those results come from a web index operated by Amazon, and they are served through the AWS account of the person or organization using the plugin.